**Choosing a Claude Managed Agents notebook by the task it teaches**

Anthropic's claude-cookbooks repository includes notebooks for Claude Managed Agents, its hosted runtime for stateful, tool-using agents. The five choices below each come with sample data in `managed_agents/example_data/`. Runtimes are approximate.

**If the agent has to carry an issue through to a merge,** run `CMA_orchestrate_issue_to_pr.py` (5 minutes). It works through a mock `gh` command-line script that keeps its state in `.gh-state/`. Before the pull request can merge, the agent has to recover from a continuous integration (CI) failure and address a review bot's docstring nit.

**If the task is checking someone else's pull request,** run `CMA_review_pull_requests.ipynb` (10 minutes), which finds, proves and fixes bugs using `prompts/find.md`, `prove.md` and `patch.md`. Its `pr_review/` data is also read by `claude_agent_sdk/pr_review_crew/pr_review_crew.ipynb`, so both notebooks follow the same pull request.

**If decisions need a human in the loop,** run `CMA_gate_human_in_the_loop.py` (3 minutes). It builds approval lanes with custom tools, using a `policy.yaml` and twelve receipts that cover every policy branch, including a couple of ambiguous ones that the agent should escalate.

**If the agent needs retrieval from a database,** run `CMA_with_mongodb_atlas.ipynb` (4 minutes), which grounds a fraud-review agent in MongoDB Atlas. Its `seed_transactions.jsonl` file lists 20 transactions, one per line, with 1024-dimension embeddings already computed.

**If the sessions are already finished and need review,** run `CMA_agent_security_review.ipynb`, which looks for actions outside an agent's limits. Its `agent_log_review/` data supplies 60 rules, a review prompt, a verdict schema, a description template, `REFERENCE.md` and twenty example sessions: ten Managed Agents exports, six Messages API logs and four Agent SDK logs.